Picture a folder of product manuals in PDF form, each needing its tables converted into a structured format by Claude. Instead of making a separate call per manual, the application can hand over the entire set in a single request and collect the output later, after the asynchronous processing has ended. The Claude Platform feature that works this way is the Message Batches API.